Among its rules on time, the Claude for Manufacturing plugin's shared file `absent-is-not-zero.md` has this one: "Refuse to correlate across sources whose alignment cannot be established." The rule applies to the skills in Anthropic's plugin whenever they cannot establish that the timestamps of different data sources line up. According to the file, a spurious correlation presented confidently is worse than no correlation, because it closes an investigation.